A change meant to speed up a Claude API workload can measurably worsen the very thing it was aimed at. It can also miss the quality bar, or break the limit on the second wait (a wait held in check alongside the one being optimized), by a margin larger than the noise. When a change measured on its own against the current setup does any of these, a measured latency search marks it "dropped". The other two possible statuses are "kept" and "can't tell".